The standalone `GET` notification stream is a feature of legacy Model Context Protocol connections over Streamable HTTP, legacy being the era before the 2026-07-28 revision. The connection opens it after `initialize`, and its job is to carry notifications that do not belong to any request. Modern (2026-07-28) connections never open it. In the MCP Inspector, a legacy-only option named **Suppress Notification Stream** can skip it.